A museum's audio-guide backend talks to Claude Platform with a plain HTTP client and no SDK. Its developer wants the Claude Managed Agents guide to keep exhibit notes across visits and needs the URLs for managing them.

Memory stores, workspace-scoped collections of small text files that persist across sessions, are served under the base path `/v1/memory_stores`. The routes include:

```
POST   /v1/memory_stores
POST   /v1/memory_stores/{memory_store_id}/archive
GET    /v1/memory_stores/{memory_store_id}/memories
POST   /v1/memory_stores/{memory_store_id}/memories/{memory_id}
GET    /v1/memory_stores/{memory_store_id}/memory_versions
```

Stores sit at the top, with memories (the files) and memory versions (snapshots of each change) nested beneath a store's ID.

The feature is in public beta under the `agent-memory-2026-07-22` header, which SDKs set automatically and this client must send itself. Adding `managed-agents-2026-04-01` alongside it on a memory store request returns a 400. Attaching a store to a session is a session call, which still uses `managed-agents-2026-04-01`.